Claude Models on Google Cloud (Anthropic managed), the Anthropic-run Claude API reached through a Google Cloud project, has three prerequisites for account setup. You need permission to purchase in Google Cloud Marketplace on your billing account. You need permission to enable services on the project. You also need an IAM role that lets you open the Claude Console, which is the last setup step. Among the three predefined IAM roles, `roles/claude.admin` on the project is the only one that grants this.